**Q: We've scanned the same unchanged repo with a model several times. Surely it should eventually come back with nothing new, and if it doesn't, something's broken?**

No. Anthropic's guide "Using LLMs to secure source code" (May 27, 2026), which covers working with Claude Opus, says not to expect the nth run to have zero new findings. It gives two reasons. Models are stochastic, meaning their output varies between runs, and a large codebase can have a long tail of vulnerabilities that keep trickling in even when the code is unchanged. The pattern Anthropic describes is that the first run typically produces the highest number of findings. Later runs tend to produce fewer, though often more complex, vulnerabilities, because the simpler ones were patched after earlier runs.